Print statements are scattered through the code of a plant-care app. Its developer added them to see what happens when a user uploads a question: some paths send a Messages API request, some trigger a tool use that looks up frost dates, and a seasonal planner runs as a Managed Agents session. The company already pays for an observability platform that shows its database and web traffic, yet the Claude activity appears only in raw logs.

OpenTelemetry (OTel) tracing on Claude Platform replaces the print statements. Both the Claude API and the Anthropic SDK can trace Messages API requests, tool uses, and Managed Agents sessions. The developer can turn on SDK tracing, API tracing, or both, and then view the resulting traces in the observability platform the company already has, without adopting a new viewer.